**`depth` is 0 but `oldest_queued_at` has a timestamp. Bug?**

*I expected null from the self-hosted Claude Managed Agents stats call whenever nothing is waiting to be claimed.*

This can be correct. In the beta queue stats, `oldest_queued_at` is the timestamp of the oldest item still in the queue, and that includes items a worker has claimed but not yet acknowledged. `depth` counts only unclaimed items, so check `pending` for the claimed one. Use the timestamp to see how long the oldest item has waited.

The field is empty only when neither kind of item exists. Raw JSON shows `null`, Ruby `nil`, Java `Optional.empty()`, Go `""`, and Python and Rust `None`.